A credit analyst sends new figures for a lender presentation. His mapping writes millions as `$M`, while the deck uses `$MM` throughout. One slide also says "margins compressed", although the new results show margins rising.

The deck-refresh skill, from the pitch-agent plugin in Anthropic's anthropics/financial-services repository, settles both points. On units, it tells Claude to match the deck, not the mapping, so the new values appear as `$MM`. The rule is "Values change; style stays."

On the outdated sentence, the skill tells Claude not to rebuild slides. When a slide's narrative no longer makes sense with the new numbers, Claude flags it and does not rewrite it. The analyst therefore finds the margin figure updated in the deck's own style, the words "margins compressed" still in place, and a flag telling him that the statement conflicts with the new data.